**Q: I want to start a brand-new web app that will run on Domino, and I'd rather not work out the proxy settings by hand. Does the Domino Data Lab plugin for Claude have a starting point?**

Use the slash command that the Domino Data Lab plugin in the Claude marketplace provides for this:

```
/domino-app-init
```

The command initializes a new Domino-ready web application. Four framework choices are available: Vite+React, Streamlit, Dash, or Flask. As part of the setup, `/domino-app-init` configures proxy-compatible settings and the `app.sh` file, so the proxy-related configuration you wanted to avoid writing yourself is part of what the command sets up.